**Claude Opus 5.6 and the wait for account confirmation**

Claude Opus 5.6 on Amazon Bedrock is not the model to switch to yet if you need zero data retention and your account has not been confirmed for it. Unconfirmed accounts can run Claude Opus 5.6 only in a mode that retains prompts and responses. The recommended course is to remain on Claude Opus 5.5 and move only after your AWS account team or your Anthropic account team confirms the account.